**After a tool result gets cleared, what's left in the spot where it used to be? And does the call that produced it vanish as well?**

Placeholder text takes its place. With the `clear_tool_uses_20250919` strategy of context editing on the Claude API, every cleared result is replaced by text indicating to Claude that the result was removed.

The call itself survives by default. Only tool results are cleared, while tool calls, meaning the tool use parameters, stay in the history. To clear both the results and the calls, set `clear_tool_inputs` to `true`. Context editing is in beta, so requests using this strategy need the header `context-management-2025-06-27`.